**I'm reading through the saved output of the Claude Cookbook RAG notebook and there's a scary-looking XML parsing error partway through the end-to-end eval. Did the whole run crash there?**

It didn't crash; the evaluation continued with the next question. The recorded run in the July 2024 Claude Cookbook guide "Retrieval augmented generation" logged lines such as this one:

```
ERROR:root:XML parsing error: mismatched tag: line 9, column 182
```

The judge, Claude 3.5 Sonnet, replies in XML, with an `<explanation>` and an `<is_correct>` verdict inside a `<content>` element. On the response that logged this error, the `<explanation>` text mentioned tags such as `<examples>`, `<thinking>` and `<answer>` while discussing prompting techniques, and those tags were never closed.